An office administrator at an architecture firm arranges lodging for staff who travel to building sites. A colleague has suggested a hotel add-on for Claude, and she wants to see exactly which functions it brings before she adds it.

The add-on is Brek - Hotel Wholesale Booking, a plugin in the Claude marketplace for searching and comparing hotels with public and private wholesale rates. Its listing names three tools:

- `search_accommodations`
- `get_accommodation_details`
- `get_accommodation_offers`

She can read these names next to the listing's description, which says that the plugin searches hotels and helps travelers inspect property details and compare room offers. None of the three tool names refers to payment or booking. The listing places those steps elsewhere, stating that exact private prices, sign-in, payment and booking are completed securely on brek.com.